**Delegating without retelling the whole story**

Lucía and Claude Code have spent a long session designing a caching layer, rejecting three approaches along the way. She wants a side task handled separately, and she has begun typing a long recap so the helper won't revisit rejected ideas.

A fork covers this case. In Claude Code, a subagent runs its own loop for a task, and an ordinary one begins with fresh, isolated context that doesn't include the earlier discussion. When the subagent is a fork, Claude Code loads the parent's conversation so far, the parent's system prompt, and its tools instead.

A fork of Lucía's session already has the design discussion, so the recap is unnecessary. For a task unrelated to the caching debate, a regular subagent with fresh context fits.